**What would `axt-verify` do if an event it checked yesterday came back today at another index, or with none?**

It would exit with status `1`, a verification failure. `axt-verify run`, Anthropic's verifier for the Access Transparency transparency log (beta), compares events inside its window (7 days by default) with what earlier runs recorded. Different leaf bytes, a different index, or a missing index where one existed all fail.

Duplicates fail the same way. Within one run or one `events FILE` input, an activity `id` that appears at two different indices is rejected, as is an `id` that appears twice at one index with different content. Treat these as security findings: keep the state file and output, and report them. Events older than the window are not re-checked by `run`.